The "APIs vs MCP Routing" guide in the partner-built Zoom plugin for Claude describes Zoom APIs and Zoom MCP (Model Context Protocol) as complementary. In its view, Zoom APIs are best for deterministic system integrations, while Zoom MCP is best for AI-driven tool-based workflows. For enterprise AI systems that need a stable automation core and an adaptive AI layer, the guide advises using both.